An engineering lead at a logistics startup has installed Anthropic's product-management plugin from the anthropics/knowledge-work-plugins repository. He knows it can plan the team's next two-week cycle, but he is unsure what to type to start it and what should follow the command.

The skill he wants is sprint-planning, and it runs as a slash command with this usage:

```
/sprint-planning $ARGUMENTS
```

`$ARGUMENTS` stands for whatever he writes after the command name. The skill's argument hint, the short note that suggests what to supply, reads "[sprint name or date range]". So he types `/sprint-planning` followed by either the name of the sprint or the dates it covers. The skill then plans the sprint by scoping work, estimating capacity and setting clear goals.